**Using AWS credentials to test a telemetry destination**

With an AWS access key, secret key, session token, region and workspace ID in environment variables, curl can sign a request through its `--aws-sigv4` option and test a telemetry destination:

```bash
curl https://aws-external-anthropic.$AWS_REGION.api.aws/v1/organizations/telemetry_destinations/$DESTINATION_ID/test \
    -X POST \
    -H 'anthropic-version: 2026-10-21' \
    --aws-sigv4 "aws:amz:$AWS_REGION:aws-external-anthropic" \
    --user "$AWS_ACCESS_KEY_ID:$AWS_SECRET_ACCESS_KEY" \
    -H "x-amz-security-token: $AWS_SESSION_TOKEN" \
    -H "anthropic-workspace-id: $ANTHROPIC_AWS_WORKSPACE_ID"
```

This SigV4-signed form is how Claude Platform on AWS reaches Test a Telemetry Destination, which is a beta organization endpoint.